Three headers by hand, or one value on some requests: that is the choice when you pick a tool for connecting a Google Cloud Storage bucket to Enterprise Frontier Safeguards (beta) through the Claude Platform Admin API. Using the `ant` CLI or an Anthropic SDK, the credential and API version are covered, and you pass `efs-2026-10-01` only on workspace requests that set `inference_data_privacy`, since External Storage requests (on Anthropic's record of your bucket) get it automatically. Spelling out `authorization`, `anthropic-version` and `anthropic-beta` on every call is the cURL way.